`RESOURCE_MIME_TYPE` is the constant, exported by `@modelcontextprotocol/ext-apps/server`, whose value is `"text/html;profile=mcp-app"`. Anthropic's `build-mcp-app` skill says that a widget resource in an MCP app must use it as its MIME type, because this is how the host knows to render an interactive iframe and not just display the HTML code. The `ui://` URI scheme, by contrast, is a convention.

```typescript
contents: [{
  uri: "ui://widgets/contact-picker.html",
  mimeType: RESOURCE_MIME_TYPE,
  text: pickerHtml,
}],
```